**Serving customers who aren't eligible for EFS**

Some of your customers may not be eligible for Enterprise Frontier Safeguards (EFS). On Claude Platform, you can still serve them with EFS if guardrails in your product enforce limits on instructions, output, or both, which makes the offering non-promptable. Eligibility then remains necessary only for customers who store their own safety data and review their own Safety Cases. An offering with open-ended instructions and output is promptable, so EFS there reaches eligible customers only, though others can be served with standard data retention and human review. Cloud platforms, including Claude Platform on AWS, call for checking the requirements for each kind of offering first.